Tier Design, in the social studies teacher plan of Anthropic's `k12-lesson-differentiation` skill, must be written as one `table` block and never as three labeled paragraph stacks. The columns are Below (Group A), At (Group B) and Above (Group C). The rows are Entry point / grounding, Scaffolds / extension, Conferring move and Worksheet tasks. After the table, the skill tells Claude to add a single note-style `callout` holding a misconception watch: the pattern plus a teacher prompt, in at most 2 sentences for each tier that needs one.